# Problem Set: Converting Words to Tokens Across Claude Tokenizers

**Background.** A tokenizer splits text into the tokens that Claude models count. Claude Opus 4.7 introduced the current one, which fits roughly 555k words (about 2.5M Unicode characters) in 1M tokens. Earlier models, including Claude Opus 4.5, fit about 750k words in 1M tokens. All answers below are estimates.

**Problem 1.** Does a 120,000-word set of interview transcripts fit in the context window of Claude Opus 4.5?

*Solution.* At 750k words per 1M tokens, the transcripts take about 160k tokens. The window is 200K tokens, roughly 150k words, so they fit.

**Problem 2.** How large is the same text on the current tokenizer?

*Solution.* About 216k tokens. That exceeds 200K, but Claude Fable 5.2, Claude Opus 5.6, Claude Sonnet 5.6 and Claude Haiku 5.5 each have a 1M-token window, five times that of Claude Opus 4.5.

**Problem 3.** Can one synchronous Messages API response hold 60,000 words?

*Solution.* On Claude Opus 4.5 that is about 80k tokens, over its 64K max output. On the current tokenizer it is about 108k tokens, under the 128K limit that all four current models share.

**Problem 4.** Would the `output-300k-2026-03-24` beta header rescue Claude Opus 4.5 in Problem 3?

*Solution.* No. The header applies on the Message Batches API and raises output to as much as 300k tokens for nine models: Claude Haiku 5.5; Claude Sonnet 4.6, 5 and 5.5; and Claude Opus 4.6, 4.7, 4.8, 5 and 5.5. Claude Opus 4.5 is not one of them.